**Q: How does Brendan MacLean steer Claude Code away from just trying fixes until one works? And how does he get that guidance loaded at the right time?**

He uses a debugging skill. Skills are an open format for giving agents capabilities and expertise, and MacLean's debugging skill for Skyline, the MacCoss Lab's protein analysis software, is designed to pull Claude out of what he calls "guess and test" mode. It pushes Claude toward root cause analysis before attempting any fix. Skills can be triggered manually or automatically, and he tunes his most critical ones with explicit conditions. The debugging skill's description reads:

```
ALWAYS load when investigating bugs, failures, or unexpected behavior.
```